A plugin archive uploaded for Claude Tag through organization settings can take one of three layouts. The first has the `.claude-plugin/plugin.json` manifest at the archive root and gives each skill a folder of its own:

```text
.claude-plugin/plugin.json
skills/<name>/SKILL.md
```

The second wraps that same structure in a single top-level folder. The third is for one skill only: a `SKILL.md` at the top level, with frontmatter that declares the plugin's components. A skill is a set of instructions for a tool or process, and a plugin bundles one or more of them.